**Q: What did 0.9.0 of anthropic-sdk-python change? Something about None?**

Yes. Version 0.9.0 of the Anthropic Python SDK, released on 2024-01-08, added a `None` default value to nullable response properties. A nullable property is a field on a response object that is allowed to hold no value, and `None` is how Python represents that. From this release, such properties had `None` as their default. It was the one feature listed for 0.9.0, which sat between 0.8.0 (2023-12-19, the Messages endpoint with streaming helpers) and 0.10.0 (2024-01-18, streaming raw responses). The change concerned response properties specifically.